The Clarivate IPOne CompuMark Trademarks plugin in the Claude marketplace lists nine tools. Each name begins with the prefix `ip-one___`, which ends in three underscores. The full names are:

```
ip-one___trademark-content
ip-one___trademark-count
ip-one___trademark-fulltext
ip-one___trademark-goods
ip-one___trademark-knockout-search
ip-one___trademark-search-field-names
ip-one___trademark-search-field-operators
ip-one___trademark-search-register-office-codes
ip-one___trademark-search
```

Five of the nine names contain the word "search", while the other four end in "content", "count", "fulltext" and "goods".